A restaurant group's menu-planning agents run on self-hosted Claude Managed Agents under Docker Compose. The developer has just added a memory limit to the `cma-server` service in `docker-compose.yml` and wants it live without breaking the chefs' work.

The order of steps matters:

1. Wait for sessions to go idle and for their sandboxes to stop. Doing otherwise can interrupt sessions or lose unsaved memories.
2. Open a terminal with no `ANTHROPIC_`, `CMA_`, `SSL_CERT_`, or proxy variables set.
3. Recreate the container, using the same `COMPOSE_FILE` value or `-f` options that started the stack:

```bash
docker compose up -d --force-recreate cma-server
```

4. Confirm that the service shows `healthy`:

```bash
docker compose ps cma-server
```

The startup log's `event read limit` line then shows how many bytes of one thread's events the server reads into memory under the new limit.